**If more than one price override fits a request, which wins? First in the file?**

Specificity decides it. When several `pricing.overrides` rows in `gateway.yaml` match a request, the Claude apps gateway's spend meter picks the most specific one, in this order:

1. The row whose `model` is the exact string sent upstream, meaning to the inference provider
2. The row matching the exact ID the client sent
3. The row naming the built-in model, such as `claude-sonnet-4-6`

For example, if the gateway sends an inference-profile ARN upstream and a row for that upstream names the ARN, that row is chosen over one naming the client's ID or the built-in model.